# Comparison: Four Families of Tools in the Legistry Connector

The Legistry connector, which links Claude to the records of a German GmbH or UG, names most of its listed tools with an English verb and a German noun. Four families show how the names line up with the capabilities in its Claude marketplace listing.

| Family | What Claude can do | Tools |
|---|---|---|
| Invoicing | Issue invoices and credit notes, view open invoices, create dunning notices (Mahnungen) | `create_rechnung`, `create_mahnung` |
| Trade filings | Fill out trade registrations, re-registrations and deregistrations, and send them for signature | `create_gewerbeanmeldung`, `create_gewerbeummeldung`, `create_gewerbeabmeldung`, `create_gewerbeanmeldung_unterzeichnung_link` |
| Formation | Prepare notary matters, opening balance sheets and Transparenzregister (transparency register) entries | `create_notar_vorgang`, `create_eroeffnungsbilanz`, `create_transparenzregistereintrag` |
| Contracts and resolutions | Draft employment, loan and management contracts and shareholder resolutions | four create and finalize pairs, shown below |

The last family differs from the others because each of its four document types has two tools, one to create and one to finalize:

- Employment contract: `create_arbeitsvertrag` and `finalize_arbeitsvertrag`
- Loan contract: `create_darlehensvertrag` and `finalize_darlehensvertrag`
- Management contract: `create_managementvertrag` and `finalize_managementvertrag`
- Shareholder resolution: `create_gesellschafterbeschluss` and `finalize_gesellschafterbeschluss`

Among the trade filing tools, three names share the stem Gewerbe (trade) and vary only in the action: Anmeldung is a registration, Ummeldung a re-registration and Abmeldung a deregistration. The fourth name extends the registration tool with `unterzeichnung_link`, where Unterzeichnung means signing. In the formation family, Vorgang means a matter or process, and Eröffnungsbilanz, written `eroeffnungsbilanz` in the tool name, is the opening balance sheet.